A language-tutoring chat runs on Claude Haiku 5.5 with `thinking: {"type": "disabled"}` for snappy small talk. When a learner submits an essay, the app tries to make that single turn more thorough, and the API answers with a 400 error.

Two settings are in conflict. The app uses a per-message `output_config.effort`, which changes effort (how many tokens Claude spends) within a conversation. Claude Haiku 5.5 allows this on supported platforms and keeps the prompt cache when it happens. With thinking disabled, though, the level is fixed: a per-message value at a different level is rejected.

Varying effort turn by turn requires adaptive thinking. The developer should omit the `thinking` field or send `thinking: {"type": "adaptive"}`. Small talk can then run at `low`, the level that suits chat on Claude Haiku 5.5, and the essay turn can use a higher level.